A session that is only waiting for its user no longer has to end as a reported failure on a Claude Code self-hosted runner. Release 2.1.260 changed the handling so the session is released, meaning paused and able to resume on the next message, and the flag affected was `--kill-session-after-min`. Another limit went away entirely in that release: the one-hour cap on background commands that subagents start. As in the main session, those commands continue until they exit or are stopped.